**`claude_directory_case_replied`**

The `claude_directory_case_replied` activity, returned by the Compliance API's `GET /v1/compliance/activities`, records that a member of the organization replied to one of the organization's open cases in the Claude directory. It carries `case_id`, the case that was replied to, and `case_type`, which is `appeal`, `unspecified`, `upload_hosts_request` or `verified_request`. The value `oauth_app_review`, listed for `claude_directory_case_created`, is not listed for this activity.

```json
{
  "type": "claude_directory_case_replied",
  "case_id": "dcas_01HX...",
  "case_type": "appeal"
}
```